In a market research assistant, Claude calls three tools at once: a currency lookup, a company profile fetch, and a survey analysis that runs for eight minutes. The logs show the first two finishing almost instantly, yet Claude says nothing for eight minutes.

That is how ordinary tool calls work on the Claude Messages API. Claude receives no results until the slow tool returns, including the results of quicker tools it called at the same time.

Async tools remove the holdup. The application answers the survey analysis call immediately with a `tool_result` block whose `status` is `"running"`, and gives the two quick calls their ordinary results. Claude can then work with the currency and profile data while the analysis continues. When the analysis ends, the application sends its output in another `tool_result` block for that call.